**HTTP 409: check the status, not the message**

HTTP 409 on a Claude Managed Agents (beta) endpoint signals that a request conflicts with the current state of the resource, and its error type is `conflict_error`. Updating an agent with a stale `version` is one example. Code that handles conflicts should test for status 409. It should never match on the `message` string in the error body, because that text can change.